# Recipe: interaction members in a TypeScript browser driver

**Goal.** Let Claude click and type through your own subclass of `BetaAbstractBrowserToolset20260801`, the base class of the beta browser toolset in the Anthropic TypeScript SDK. A member is a method of that subclass that performs one browser action.

1. **Declare each member as a class method.** The SDK finds members on the prototype, so an arrow-function field is the wrong form.
2. **Use the TypeScript spelling for typing.** The `type` member is written `type_`.
3. **Type the parameters.** A member is given the call context and a typed input object. Input types come from `@anthropic-ai/sdk/resources/beta`, as in these imports of the context type and the input type for `navigate`:

```typescript
import type { BetaToolsetCallContext } from "@anthropic-ai/sdk/helpers/beta/toolsets";
import type { BetaBrowserNavigateInput } from "@anthropic-ai/sdk/resources/beta";
```

4. **Return nothing, or a single line.** This rule covers actions such as `left_click`: every member that isn't `screenshot`, `zoom`, `navigate`, a tab member or one of the six string-returning members. Claude first reads a short confirmation from the SDK, such as `Clicked.`. Your line, if you return one, follows in its own text block. The SDK leaves any local path in that line visible.
5. **Wrap the automation call.** Catch what your browser library throws, then throw `ToolError` with wording you chose, for example "The button is covered by another element." Claude reads that message as an error result.

Skipping step 5 doesn't stop the run, but it hands over control of the wording. An uncaught exception reaches Claude as `Error: message`, carrying the library's own text, and the SDK doesn't hide local paths in a member's error text.